**Of the financial analysis charts in the initiating-coverage template, are any flagged as more important than the rest?**

Two are marked critical in the Financial Analysis & Performance section of the initiating-coverage skill's report template, found in Anthropic's anthropics/financial-services repository. Chart 2, Revenue by Product/Segment, is a stacked area chart of revenue composition by product line or business segment over time; it shows mix shift and which products are driving growth. Chart 3, Revenue by Geography, is a stacked bar chart breaking revenue down by region over time. The template's example regions are North America, Europe, Asia-Pacific and Rest of World.